**A customer sent only a written description of the part, with no print. How does quote-build treat that line?**

The quote-build skill in the Claude for Manufacturing plugin calls it path A: text specifications and no drawing. A line counts as path A when the intake form line's `geometry_path` is `A`, or when its geometry estimate has `geometry_path` set to `A` or an `origin` of `built_from_text`. Every dimension was read from text and no tolerance came from a drawing, so the price is a rough order of magnitude (ROM) and never a firm quote. Both the internal sheet and the customer document say so, in different words.